As part of Enterprise Frontier Safeguards (EFS), customer-owned storage places a workspace's data in a bucket that lives in the customer's own cloud account instead of in Anthropic-managed storage. The bucket can be on Amazon S3 or on Google Cloud Storage. Because EFS is still in beta, it is offered under whatever agreement the customer has with Anthropic, for example the Internal use only terms, the Commercial Terms of Service, and the Service Specific Terms.